An IT support analyst gets two tickets on the same afternoon. Both developers tried to set up a recurring cloud job from the Claude Code terminal. One saw a policy message, and the other was told the command doesn't exist.

The tickets can share one cause. `/schedule` creates cloud scheduled tasks, saved Claude Code jobs that run automatically in the cloud (research preview), and the command requires cloud sessions. When an organization's policy disables cloud sessions, submitting `/schedule` answers:

```
Cloud sessions are disabled by your organization's policy
```

Before Claude Code v2.1.268, the same situation returned:

```
Unknown command: /schedule
```

The analyst should check the second developer's version. On a release earlier than v2.1.268, the unknown-command text may reflect the same policy, although other unmet requirements, such as the sign-in method, can also make `/schedule` unavailable.